Sofia has a take-home exam on Friday and a journal note due next month, and she wonders whether she may use her AI study tool on either. The README for the Law Student Plugin in Anthropic's claude-for-legal repository tells students to check first. Before using the plugin on any graded work, including take-home exams, graded writing assignments, journal notes and papers, she should read her school's honor code and her professor's syllabus policy on AI tools. The README says many schools prohibit or restrict AI use on graded work, and that rules vary by course and professor. It states that using the plugin where the school prohibits it is an honor code violation and that "the consequences are yours, not the tool's." When in doubt, Sofia should ask her professor in writing. The README adds: "Don't work around the guardrails."